Lena's platform team has built several internal skills and plugins for Claude Code. While documenting the rollout, she wants to list what usage data the desktop app reports and how to stop it.

In Claude Desktop on third-party (3P), this category is product analytics. It carries feature adoption, session counts, and UI interactions, along with the answer to the question for a new user. It also carries Claude Code usage telemetry, which includes names such as those of skills and plugins, so her team's names can appear in it. No prompt or response content is included.

Setting the managed-configuration key `disableNonessentialTelemetry` to `true` turns product analytics off. On the Enterprise Admin Console, the category is switched on the **Telemetry & updates** page instead. With a bootstrap server it is already off unless the response sets the key to `false`, and the key doesn't apply where all sessions run on a server.